# Questions and answers: Claude Code's `/sandbox` errors on WSL and with broken JSON

**I made a change in `/sandbox` and got an error. Can that command really fail?**

Yes. In Claude Code, `/sandbox` changes the settings for Bash sandboxing, which limits where Claude's shell commands can write and which hosts they can reach. Saving the change can fail, and the messages you may see include `Sandboxing needs WSL2`, `Sandbox settings not changed`, and `Sandbox settings can't be changed here`. Each has its own remedy, so note the exact wording.

**Mine says `Sandboxing needs WSL2`. What do I do?**

Convert your Linux distribution from WSL1 to WSL2. Open PowerShell and list your distributions to get the name of the one you use:

```powershell
wsl -l -v
```

Next, set that distribution to version 2, putting its name in place of `<distribution>`:

```powershell
wsl --set-version <distribution> 2
```

**Why run the listing command first?**

The conversion command takes the distribution's name as an argument, and `wsl -l -v` is how you find it.

**Now I see `Sandbox settings not changed`, and the reason starts with `Invalid JSON syntax in settings file`. Is that also about WSL?**

No, this is a separate problem. The reason points to malformed JSON in `.claude/settings.local.json`. Open that file and correct its JSON. This fix applies only when the reason begins with `Invalid JSON syntax in settings file`; other reasons under the same `Sandbox settings not changed` message have different fixes.